**Q: We have another tool with its own MCP server. How do I get Anthropic's Enterprise Search plugin to search it?**

According to the plugin's source-management skill, Enterprise Search works with any MCP-connected source, and new MCP servers can be added as they become available. Adding one goes like this:

1. Add the MCP server configuration to `.mcp.json`.
2. Authenticate if required.
3. The source is included in subsequent searches automatically.

The last step happens on its own because the plugin's search and digest commands detect new sources based on the available tools and include them.